**Ticker choices for presenting the Research Desk workshop**

The presenter notes of Anthropic's Research Desk workshop, built on Claude Managed Agents, give ticker advice for two acts. In Act 3 the presenter analyzes a ticker that was not seeded during prep, such as MU or AVGO, and walks through the seeded session while it runs. In Act 5 three tickers is the suggested number, taking about 10 minutes of fan-out (one analyst session per ticker). Because the desk memory already holds the seeded notes, the head of research agent reads memory first and dispatches analysts only for what it doesn't know.